**The same secret in two places: bug or intent?**

During code review at a ski-rental startup, a teammate flags what looks like a copy-paste slip. The Python process that runs their inventory agent's jobs hands one credential to two different constructors.

The repetition is deliberate. A self-hosted worker in Claude Managed Agents (beta) is the process that claims work from the queue, and it authenticates with the environment key. In the Python SDK's always-on pattern, that key is read from `ANTHROPIC_ENVIRONMENT_KEY` and the environment's ID from `ANTHROPIC_ENVIRONMENT_ID`. The key then appears once as `auth_token` on the `AsyncAnthropic` client and again as `environment_key` on `EnvironmentWorker`:

```python
environment_key = os.environ["ANTHROPIC_ENVIRONMENT_KEY"]
environment_id = os.environ["ANTHROPIC_ENVIRONMENT_ID"]
async with AsyncAnthropic(auth_token=environment_key) as client:
    worker = EnvironmentWorker(
        client,
        environment_id=environment_id,
        environment_key=environment_key,
        workdir="/workspace",
    )
```

The reviewer can approve both lines. The host needs both environment variables set before this code runs.